Members of an online book club discuss each title with a Claude-powered moderator for weeks. The moderator runs on message threads through Claude in Microsoft Foundry, and the developer wants to condense the discussion whenever the group finishes a chapter.

Choosing the moment to summarize is what on-demand compaction offers: a beta feature where the application sends the `compaction` parameter with the `compact-2026-09-04` header and gets a summary block. It is not available with message threads, so the end-of-chapter request cannot be made on the moderator's thread.

A thread does have an alternative on three platforms. On the Claude API, Claude Platform on AWS and Claude in Microsoft Foundry, it accepts one form of threshold compaction, which works at a token threshold. The club can adopt that form, or hold the discussion outside threads and use on-demand compaction with a supported model.